Composer, Vapi's Claude-powered AI agent for building voice agents, began as a working prototype that CEO Jordan Dearsley built in a single evening on the Claude Agent SDK, a collection of tools for building agents on top of Claude Code. The SDK reduced the agent-loop and context-management code the team had to write. Dearsley said it let them move faster and reach a level of agentic reliability earlier than they otherwise would have. General availability followed 2.5 months later, delivered by five engineers led by Dev Seth, Manager, Product Engineering.